A support technician needs to look up a customer called O'Brien Supply in the company CRM, and the apostrophe in the name is the same character that encloses the text in her query. The Salesforce REST API reference in the salesforce plugin of Anthropic's claude-tag-plugins repository gives the escaping rules for string literals in SOQL, Salesforce's query language. Four characters take a backslash in front: a single quote is written `\'`, a backslash is written `\\`, a percent sign is written `\%`, and an underscore is written `\_`. The percent rule matters with `LIKE`, where `%` is the wildcard. Her lookup becomes:

```
SELECT Id, Name FROM Account WHERE Name = 'O\'Brien Supply'
```